At the moment a Claude API request begins, its input is counted against the rate limit as an estimate. The figure does not stay fixed: while the request is in progress, the API corrects it to match how many input tokens were really used. This estimate-then-adjust process is how the API applies input tokens per minute, the limit abbreviated ITPM.